An advisor responsible for a large book of households sits down late in the year with two questions. Which clients have portfolios that have wandered outside their allowed ranges, and where could losses be realized for tax purposes? Her firm keeps its portfolio data in SS&C Black Diamond.

Claude for Financial Advisors, Anthropic's suite of connectors and workflow skills for advisors, includes an SS&C Black Diamond connector. A connector lets Claude access a provider that the advisor relies on. This one brings portfolio, performance, holdings and rebalancing data into Claude.

With that data available, she can review her book, spot clients out of tolerance, and surface tax loss harvesting opportunities. She can also generate client reports, tasks and rebalance sessions through the connector, and those are produced with her approval.